# Worked example: debugging a build pane in a Claude Code mod

A developer writes a Claude Code mod named `first-mod`. It opens a pane with `$.ui.open` and announces the result of a build with `$.ui.toast`. Four things go wrong in turn.

**No pane.** The mod opens the pane on its own, and nothing appears. The developer inspects the result of `$.ui.open`: `isPlaced` is `false` and `reason` begins with `unasked below`. The options are a wider terminal or opening the pane from a command or a button. The developer moves the call into a command.

**Dead hotkeys.** The pane now shows, but its hotkeys don't respond until the developer presses Ctrl+X then Tab, because the pane lacked keyboard focus. In fullscreen rendering, a click on the pane does the same job. Since a command opens the pane, opening it with `focus: true` makes it take focus right away.

**Missing toast.** The build ends and no toast is visible. After restarting with `claude --debug`, the developer finds `$.ui.toast (first-mod): build finished` in the debug log, which confirms the call ran. Had that line been absent, the next search would be for a refusal such as `first-mod: $.ui.toast dropped: timeoutMs is a whole number of ms, 1 to 60000`. The cause here is `holdToasts`, which the mod passed when opening the pane. Closing the pane would end the hold, but this pane is meant to stay open, so the developer removes `holdToasts` from the `$.ui.open` call and opens the pane again. A pane opened with `holdToasts` by another mod holds toasts in the same way.

**Nothing in a `claude -p` run.** There, `isPlaced` is `false` with a `reason` starting `no-surface`, as it would be in an Agent SDK run: nothing is attached to draw on. The `command.run` hook returns `{ text }` instead.